**I've run search accounts for years, and the part that eats my week is bids and pacing. My understanding is that Adspirer Search Ads takes on budget management too, not only campaign setup. Correct?**

Yes, according to its listing on the Claude marketplace. The listing says Adspirer Search Ads manages both bids and bid strategies. It also says the plugin paces spend so that budgets land where you want them, and that it shifts money toward whatever is converting. These appear among the tasks Adspirer keeps doing after a campaign launches on Google Ads or Microsoft Advertising (Bing Ads). The listing also states that you set the strategy and approve the moves.